Two waiting periods apply when a workspace without a bucket, or a brand-new one, begins writing to a bucket that you own. The first lasts until a new object shows up, which is typically under 10 minutes but has no guaranteed limit. The second is a further 10 minutes counted from that first object. A team that sees the object at 14:06 should therefore hold its verification and production cutover until 14:16. This timing belongs to customer-owned storage, which Enterprise Frontier Safeguards (EFS), a beta offering from Anthropic, requires.